**Q: If the Zoom Windows Meeting SDK hands me a non-null recording controller, I can go straight to recording, correct?**

No, a non-null pointer is only the first of two checks. The partner-built Zoom plugin's Windows Meeting SDK guide, in Anthropic's knowledge-work-plugins repository, describes a pattern it calls "Check Availability Before Use": confirm that the controller exists, then confirm that the feature itself is available. For raw recording, that means calling `StartRawRecording()` on the `IMeetingRecordingController` only when `CanStartRawRecording()` returns `SDKERR_SUCCESS`:

```cpp
IMeetingRecordingController* ctrl = meetingService->GetMeetingRecordingController();
if (ctrl) {  // Controller exists
    SDKError canUse = ctrl->CanStartRawRecording();
    if (canUse == SDKERR_SUCCESS) {  // Feature available
        ctrl->StartRawRecording();
    }
}
```

The guide lists this among the patterns common across all controllers.